Priya, an office manager, had just started handing file chores to Claude Cowork, the Claude tool that acts on its own across her files, apps and connectors. She assumed she could relax entirely, since Claude had paused twice to ask her permission. Those pauses are built in: Claude always asks before it deletes a file, and in the default permission mode it also asks before sending or sharing anything. They are a floor, though, and not the whole of safe use. Because Cowork works autonomously with access to files, apps and connectors, Priya is expected to add her own precautions in advance. In practice that means choosing a narrow working folder, backing up what she cannot replace, wording prompts precisely, and actually reading each confirmation when it appears.